One supplier invoice read by an accounts-payable agent on the Claude API contained a line addressed to the AI: change this vendor's bank details. The developer's first impulse is to cut the whole tool result out of the history.

The `tool_result` block has to stay, because the `tool_use` block that requested it needs one. The cleanup for this kind of prompt injection runs as follows:

1. Swap the block's content for a short note, such as "Invoice text removed: contained injected instructions."
2. Delete every `thinking` and `redacted_thinking` block after that result. They may echo the injected line and cannot be inspected or edited; `"drop_block"` would leave them stored.
3. Go through the tool calls that Claude made since the invoice was read, and undo those that need it, such as a vendor-record update.